Anthropic's Enterprise AI Transformation Guide says most successful AI pilots run 8-12 weeks, a span it describes as long enough to see meaningful patterns and short enough to maintain momentum. The first 2-3 weeks go to onboarding and adjustment as users learn the tool. Measurable efficiency gains typically emerge by week 4-6, and quality improvements and adoption patterns become clear by week 8-10.